**Four datetime behaviors lost to one design choice**

Choosing JavaScript's `Date` cost the scratch TypeScript port of toml 0.10.2 (Translation B) four behaviors: non-UTC offsets were rebased, naive datetimes became impossible, date-only and time-only types were unrepresentable, and the `_dump_time` local-time rule disappeared. `toISOString()` always returns UTC with milliseconds:

```
Python: 2020-01-02T03:04:05+02:00
B:      2020-01-02T01:04:05.000Z
```

The rulebook port (Translation A) stored components and the raw offset in tz.ts class stubs, so it could match Python on offset and naive datetimes. Rulebook section S2 had warned "do NOT use JS Date", and the run1-toml difference report in Anthropic's `code-migration-kit-with-claude-code` repository gave a decisive "rulebook right".